**Our launch is close and we already run our own API servers. Can Claude traffic from the iPhone app go through those, so no Anthropic key ends up in the binary?**

Yes. Claude for Foundation Models, the beta Swift package that connects Claude to Apple's Foundation Models framework on the OS 27 betas, has a `.proxied` auth mode for production. Point `baseURL` at your relay. The relay adds the Claude API credential server-side, so the app ships no key:

```swift
ClaudeLanguageModel(
  name: .sonnet5,
  auth: .proxied(headers: ["X-App-Token": "..."]),
  baseURL: URL(string: "https://api.example.com/claude")!
)
```

Whatever you put in `headers` travels with every request, which gives your server something to authorize the caller with. If your proxy needs no headers, pass an empty dictionary, `[:]`.